**Worked example: three gaps, one new export in Claude Desktop on 3P**

Priya moved her Claude Desktop on third-party (3P) data to a new laptop with an export (a zip file) from a version before 6.6395.0. The laptop had plenty of free disk space. She notices three gaps.

*A chat has lost its attachments.* The export left them out. Because a later import adds no files to a session already on the device, she needs a new export, must delete the chat on the laptop, and then imports the new file, which brings the chat back with its files. Had the laptop been short of disk space, the fix would have been to import the original file again.

*A project lacks several files.* Versions before 6.28899.2 can cause this. She never merged the project into another, so a new export from an updated old device can fill the gap.

*A Code session is absent.* The import wizard had added it on the old device, and she never sent a message in it. Exports before 7.37095.0 leave out such sessions, as well as ones the automatic copy added, without listing them on the last screen.

Her repair:

1. She updates both devices, taking the old one to 7.37095.0 or later.
2. She exports with a date range covering the chat and the Code session.
3. After saving what she added to the chat, she deletes it on the laptop.
4. She imports the new file, clicks **Import** on the **Review** step (the right click even if it reads **Nothing new to import**), and then **Import as my own**.

The import puts the missing files in the project's folder.